No separate eligibility step comes before a return in the single-loop version of the Tamberwick Home support desk, a made-up example in Anthropic's GitHub repository anthropics/single-agent-loop-kit. The reason is that the check happens inside the tool that opens the return: it applies the return policy on its own and refuses any order that does not qualify. The `returns` skill names that tool as `start_return` and directs the agent to begin returns with it.